Reviewing how Claude Platform handles data during a pre-send token count means looking at one endpoint and two statuses. The zero data retention status is Eligible, though restrictions apply to Covered Models. The HIPAA readiness status is Eligible as well. Both belong to token counting, the feature for counting tokens before sending requests, and the single endpoint they cover is `/v1/messages/count_tokens`.